Mei wants to tell her research agent which folder holds its saved notes, and she has been guessing the location from the title she picked, "Q3 Lab Notes (Draft)".

Those notes sit in a Claude API memory store (beta), a named container for agent memories that is mounted as a directory when attached to a Managed Agents session. The directory is under `/mnt/memory/` and is based on the store's `name`. The name is lowercased, and every run of characters other than ASCII letters and digits becomes one hyphen. "Q3 Lab Notes" thus turns into `q3-lab-notes`, and a space followed by a parenthesis collapses into a single hyphen.

Mei doesn't need to compute the location herself. The session's memory store resource gives the exact path in its `mount_path` field, and she can read it from there.